**Q: We're dropping both Claude's Code Review and Claude Approvals this week. I was going to disable Code Review first, since that should stop the review charges right away. Does the sequence matter?**

It matters, and it's the reverse of your plan: turn off Claude Approvals first, then Code Review. An Approvals policy can start billed reviews even where Code Review is off. For example, a policy that names `claude/code_review` in an `if` condition or under `advisory` can be billed for a Code Review when a pull request opens and at each push.

Claude Approvals is the GitHub check that reports who still has to approve. Once you delete its policy files or turn it off, Code Review runs by its own settings, and those reviews are billed, so turn off Code Review next.